**Member removal: timing and confirmation**

Removing a member from a Claude organization normally ends their sign-ins within a few minutes, including Claude Code sign-ins on remote machines used by Claude Desktop's SSH sessions. If an identity provider manages membership through SCIM, the few minutes begin only after the provider has sent the change. Afterward, open the **Members** page at claude.ai and check that the person is gone. Where their email address was changed earlier in the identity provider, search for the earlier address as well.